**My MCP server shows `failed` with "Couldn't read the stored credentials". Is my token expired?**

*Running an agent on the Claude Agent SDK. I assumed the server rejected my login.*

That error points at the local side. When an MCP server's status is `failed` and the `error` in its `McpServerStatus` entry (the SDK's status record for that server) starts with `Couldn't read the stored credentials` or `A request to MCP server`, Claude Code couldn't read its credential store. The server issued an authorization challenge, and Claude Code had no token to send in reply. The agent run continues without the server's tools.

Compare this with `needs-auth`, which means Claude Code found no usable sign-in. The version matters too: before Claude Code v2.1.307, a locked login keychain on a Mac produced `needs-auth` instead of `failed`.